**Anthropic's suggested system prompt for advisor use in coding**

The suggested system prompt for Claude's beta advisor tool (`advisor_20260301`) has two blocks: timing guidance, followed directly by guidance on how to treat the advice. Prepend both to the executor model's system prompt, ahead of any other sentence mentioning the advisor. They target consistent timing and around two to three advisor calls per coding task. Without such steering, executors tend to under-call the stronger advisor model in some domains, particularly coding. Claude Haiku 4.5, which applies the default guidance conservatively, has an alternative block for predominantly coding or write-task workloads.